Every Friday, Elena posts a one-line summary of how her team's Claude Code plugin performed. She has been averaging the individual test scores on a calculator.

The suite-wide figures are already computed in the JSON result of `claude plugin eval` (Claude Code v2.1.269 or later), found in `aggregate-result.json` or the `--json` output:

- `aggregates.overallScore` is the mean case score across the suite.
- `aggregates.casesPassed` counts the cases at or above `--threshold`, and `aggregates.casesTotal` is the total number of cases.
- `aggregates.meanDelta` is the mean `Δ` across cases, under the two-arm mode.

An arm is one side of the comparison, either with the plugin or without it, and `Δ` is the with-plugin score minus the no-plugin score. Passing `--ablation with-without` adds the no-plugin baseline.

```python
import json

a = json.load(open("results.json"))["aggregates"]
print(a["overallScore"], f'{a["casesPassed"]}/{a["casesTotal"]}')
```